HTTP 404 on the Claude API (error type `not_found_error`) does not always mean that a model ID was misspelled. Three further causes produce it: the ID belongs to a retired model, the model exists but is not available to the organization, or the request went to an invalid API endpoint. A 404 is not retryable. For the model-related causes, `GET /v1/models` shows which models the organization can use.